Four repositories at a drone-survey company talk to Claude: a Python report writer, a Ruby customer portal, a Go upload service, and a folder of shell scripts built on Anthropic's `ant` command-line tool. The tech lead expects four different target numbers for the move to Claude API version `2026-10-21`.

For this particular set, one number covers everything. Version 2.0.0 is the release to install for the Python `anthropic` package, the Ruby `anthropic` gem, the Go SDK and the `ant` CLI.

Two of them also change paths. The Go SDK's module becomes `github.com/anthropics/anthropic-sdk-go/v2`, and installing the CLI with `go install` now needs `github.com/anthropics/anthropic-cli/v2/cmd/ant@latest`. Any Amazon Bedrock calls to models numbered 4.6 or lower stay on their current SDK version, because Bedrock offers `2026-10-21` only for Claude 4.7 and later.